# Reading a Skills Request Argument by Argument

The Python call below asks Claude Opus 5.6 (`claude-opus-5-6`) for a slide deck through the Messages API. It relies on an Agent Skill, which is an organized folder of instructions, scripts and resources that adds to Claude's capabilities. The Claude API supports pre-built Skills as well as custom Skills that developers create and manage, and this call uses a pre-built one.

```python
client = anthropic.Anthropic()

response = client.messages.create(
    model="claude-opus-5-6",
    max_tokens=4096,
    container={
        "skills": [{"type": "anthropic", "skill_id": "pptx", "version": "latest"}]
    },
    messages=[
        {"role": "user", "content": "Create a presentation about renewable energy"}
    ],
    tools=[{"type": "code_execution_20250825", "name": "code_execution"}],
)
```

**`anthropic.Anthropic()`** creates the client. Credentials are the first of two prerequisites for Skills, and they can be for the Claude API or for a cloud platform that offers Skills.

**`model`** has to name a model that appears in the API support section of the code execution tool, since Skills depend on that tool.

**`container`** is where Skills are declared. Its `skills` list holds one entry here. The `type` and `skill_id` fields are required, and they select Anthropic's `pptx` Skill. The `version` field could be left out, because it is optional; when it names a specific version, it pins the Skill to that version.

**`messages`** holds an ordinary user request for a presentation about renewable energy.

**`tools`** meets the second prerequisite. Skills connect to the Messages API through the code execution tool and run in its execution environment, so a request with Skills in `container` must also list this tool.